A startup founder will show a voice assistant to investors next week and wants the small crackles in its replies gone completely. He is on the speech service's no-cost plan.

The ElevenLabs <> Claude cookbook in Anthropic's claude-cookbooks repository says audio popping is expected behavior when using MP3 format on the ElevenLabs free tier, where MP3 is required. Streamed MP3 chunks occasionally contain incomplete frames that cannot be decoded, and skipping them can leave brief gaps.

Eliminating the popping entirely takes two changes. First, he upgrades to a paid ElevenLabs tier. Second, he modifies the script, `stream_voice_assistant_websocket.py`, to use the `pcm_44100` format instead of MP3. The cookbook's reason is that the PCM format provides cleaner streaming without decoding issues. The upgrade alone leaves the script on MP3, so both steps are part of the fix.